**Q: What's `strtab`, and should my tooling expect it in a hillclimb `state.json`?**

`strtab` is a deduplication map that exists only in the data embedded in `report.html`, the output of the hillclimb eval report in the Claude API skill. It is never written to `state.json`, so tooling that reads the state file won't meet it.

```ts
strtab?: { [key]: string }
```

A string qualifies when it is at least 1 KB and repeats across transcripts. Such a string is stored once in the map, and each place where it occurred holds the reference `"\u0001S:<key>"` instead. `hc-adapt.js` resolves those references at load. A script that pulls the embedded data out of the HTML directly has to look up the keys itself.